`skills-2025-10-02` identified the beta under which Agent Skills launched on October 16, 2025. Anthropic introduced Skills as a new way to extend Claude's capabilities. Each Skill is an organized folder holding instructions, scripts, and resources, and Claude loads it dynamically to perform a specialized task. One prerequisite applied at launch: the code execution tool had to be enabled.